Tomasz volunteers as the developer for a community sports league. His Zoom chat bot sends every incoming request through one long function, and one of its buttons builds a full season schedule before the server replies. He wants a cleaner structure and a faster answer.

Anthropic's knowledge-work-plugins GitHub repository holds a partner-built Zoom plugin whose Team Chat webhook events reference has a handler checklist for the Zoom Chatbot API. A handler is the code that receives webhook requests. Two items apply to his bot: "Route by event type and action values" and "Respond quickly; do heavy work async if needed."

Following the first, Tomasz branches on the event type, such as `interactive_message_actions` for a button click or `chat_message.submit` for a form, and then on the action values. Following the second, he replies promptly and builds the schedule asynchronously, meaning separately from the response.